The 2026 Agentic Coding Trends Report, written by Anthropic, describes a division of labor suggested by the patterns emerging in 2026. Software development, it says, is evolving toward a model with two parts. Human expertise focuses on defining the problems worth solving, while AI handles the tactical work of implementation.